Suppose a team runs a project-tracking website and also offers a connector in Claude. It wants Claude users to become its own users, registering or logging in from either place with the account they already have. The team would get each person's approved name and email address and would never see that person's Claude credentials. The Claude Platform feature for this job is Sign in with Claude, which is in beta.